The collection path `/v1/environments` in the Claude Managed Agents (beta) API supports two methods. `POST` creates an environment, a reusable configuration template for the containers that sessions use. `GET` lists environments, and the list is paginated through the `limit` and `page` parameters.

```
POST /v1/environments
GET  /v1/environments
```